Having found that the primary version of a Google Cloud KMS key was disabled, an administrator at an animation studio enables it. Her first try at adding the key on claude.ai had ended with "The encryption key couldn’t be added.", and she is now copying the key's details into a notes file, expecting to type them all again.

That copy isn't needed. When adding a customer-managed encryption key (CMEK) on claude.ai fails, the retry keeps what she entered:

1. Click **Add key** again. The dialog box opens with the earlier details.
2. Select the checkbox.
3. Click **Continue**.
4. Click **Add**.

The original error meant that the check on the key failed, and **Add** runs that check, so the cause should be fixed before the retry.